**What the Azure-hosted Foundry list for browser use contains, family by family**

Microsoft Foundry (hosted on Azure) offers Claude's browser use tool through the Messages API. The tool lets Claude read and act on webpages in a browser that your application runs. Comparing this platform's models with those of two AWS platforms, Amazon Bedrock (bedrock-runtime) and Claude Platform on AWS, shows where it is complete and where it stops short.

The Haiku family is identical everywhere. Claude Haiku 5.5 is the sole Haiku model listed for browser use, and all three platforms carry it.

Sonnet coverage is also complete. Foundry hosted on Azure lists Claude Sonnet 5.6, Claude Sonnet 5.5, and Claude Sonnet 5, and so do both AWS platforms.

Opus is where the lists begin to separate. Claude Opus 5.5, Claude Opus 5, and Claude Opus 4.8 support the tool on all three, whereas Claude Opus 5.6 appears only on bedrock-runtime and Claude Platform on AWS. The version number 5.6 therefore predicts nothing here: Foundry hosted on Azure lists Claude Sonnet 5.6 and leaves out Claude Opus 5.6.

Fable is absent altogether from the Azure-hosted list. Together with the missing Opus version, that makes four models that Claude Platform on AWS has and Foundry hosted on Azure lacks: Claude Fable 5.2, Claude Fable 5.1, Claude Fable 5, and Claude Opus 5.6.

These gaps belong to the Azure-hosted option specifically. Microsoft Foundry (hosted on Anthropic) has a different list for browser use, and it includes all four of those models.